**Why an organization Admin can't administer Claude Tag**

A member might hold an administrative role in the Claude organization and still be limited, in Claude Tag, to what an ordinary member can do in the Slack channels they belong to. This happens when the role is the built-in **Admin** role. Administration of Claude Tag, such as binding access bundles to scopes, comes from being an Owner or from a separate permission that **Admin** doesn't carry. On the Enterprise plan an Owner can delegate that permission, which is named **Claude Tag Admin**.